**I've worked with Zoom SDKs before and would rather go to the original documentation. Which docs does the Zoom plugin's Unity skill rely on?**

Three are named under Key Sources in the `zoom-video-sdk-unity` skill, which is part of the partner-built Zoom plugin in the anthropics/knowledge-work-plugins repository:

- Docs: https://developers.zoom.us/docs/video-sdk/unity/
- API reference: https://marketplacefront.zoom.us/sdk/custom/unity/index.html
- Broader guide: `../SKILL.md`

The first link goes to the Zoom Video SDK docs for Unity, and the second goes to the Unity API reference. The third is a file inside the plugin itself: the parent Video SDK `SKILL.md`, one directory above the Unity skill's folder, `partner-built/zoom-plugin/skills/video-sdk/unity/`.